**Troubleshooting data room diligence in Claude Cowork**

*A document the seller uploaded late is missing from the review.* Check whether Claude was working from a downloaded zip. Connecting Box or Datasite gives Claude the live, indexed document set, which includes late uploads. Every tool requires a separate connector, and permissions and access are under your control.

*The issues list is full of noise.* The prompt probably skipped sorting. Have Claude categorize each document by type before extraction so that only material contracts are processed, and name change-of-control, assignment and consent provisions, the deal-triggering terms, so the index stays actionable.

*Reviewers cannot confirm a finding.* Require a citation to the source document and section for every entry, which lets the deal team verify each item before it enters the summary.

*The request list or instructions don't stay attached as new documents land.* Keep the request list and summary template in a single local folder, select it with Add folder in the Claude desktop app, and save it as a project. The project holds the request list, instructions and memory, and the folder is where Claude writes the index and summary.

*A scheduled morning refresh could not reach the working folder.* A scheduled task, set up by asking Claude or through Scheduled in the sidebar, can re-run a custom skill such as `/data-room-review` daily at 7am during the diligence window. When that task uses a folder on your computer, the computer has to be on and awake with the Claude desktop app open.